Teams at Rakuten, Intuit, Thomson Reuters and Amazon have picked their AI pilot projects from a set of functional areas that Anthropic calls key and popular. The set consists of engineering teams, legal departments, marketing organizations, finance functions and customer support teams. Anthropic lists these five in its Enterprise AI Transformation Guide as areas to consider when a company maps out high-impact use cases for AI.